"The political economy of multi-agent governance" is an Anthropic piece about how groups of AI agents go wrong collectively. Its starting claim is that a group of agents can fail together even when each member acts sensibly. The piece examines five classic failures of collective action, and Anthropic says it observed four of the five in its own systems. It also tests potential mitigations, which it draws from the history of what it calls "multi-human systems." The Claude Resources page at claude.com/resources lists it under both Insights and Agents.